This line in the Claude Desktop on 3P logs reports a blocked download on macOS:

```
PAC fetch from … refused: macOS requires https for this address (App Transport Security)
```

It means that macOS declined to fetch the sandboxed shell's copy of the PAC (proxy auto-configuration) script from a plain `http://` address. The sandboxed shell is the isolated environment where commands that the agent runs in a task execute.